**Upgrading from Claude Haiku 3 to Claude Haiku 5.5. Does my switch statement on why a response ended need new cases?**

Add two if they're missing: `refusal` and `model_context_window_exceeded`. The Messages API reports why a response ended in the `stop_reason` field, and code coming from Claude Haiku 3 or Claude Haiku 3.5 needs to handle both of these values once it calls Claude Haiku 5.5. Look through every place that branches on `stop_reason`, and give each of the two values its own deliberate handling.